**Inside a Claude Code mod's `settings.read` hook, can I see what each settings source contributes, and not just the merged result?**

Read `e.layers` on the event. It's an array with one `{ source, settings }` object for each source that is in use and holds settings. The entries go from lowest precedence to highest: `plugin`, `user`, `project`, `local`, `flag`, `policy`.

Two conditions apply. The field requires Claude Code v2.1.304 or later, and it's empty in `claude plugin test`, so a test run won't show you any layers. When a mod asked for one source only, `e.source` names it and `e.layers` contains that layer alone.